A Claude user who has uploaded or created a plugin can pass it to chosen colleagues inside the organization, provided the account is on a Team or Enterprise plan. The method matches the one used for sharing skills. Only plugins that the sharer uploaded or created qualify. Anthropic announced this capability in the Claude changelog under the title "You can now share plugins".